**`setting_sources=["project"]` in the Claude Agent SDK**

`setting_sources` is the `ClaudeAgentOptions` parameter that decides whether the Claude Agent SDK loads settings stored on the filesystem. According to the Claude Cookbook chief of staff agent notebook, published September 12, 2025 and written in Python, the SDK did not load such settings unless the list included `"project"`. Output styles and slash commands were the named examples, and the notebook stated that the requirement applied to all filesystem-based settings.

```python
ClaudeAgentOptions(
    cwd="chief_of_staff_agent",
    setting_sources=["project"],
)
```